**We've built plenty on the Zoom Video SDK for Web but never touched subsessions. What does the API give us for creating, opening and messaging them?**

`SubsessionClient` is the feature client for this, and five of its methods are listed. You create subsessions with `createSubsessions(names)` and open them with `openSubsessions(rooms)`; note that the first takes `names` and the second takes `rooms`. A message is broadcast with `broadcast(message)`, and `closeAllSubsessions()` closes all of them without any parameter. Those four return `ExecutedResult`. The fifth, `getSubsessionList()`, gets the subsessions and returns them as `Subsession[]`.